**Git context in Claude Code**

Git context in Claude Code consists of two things that Claude receives by default. The first is a set of built-in instructions on how to write commits and pull requests, which Claude Code places in the Bash tool's description. The second is the git status snapshot, read when a conversation starts. It holds the current branch, the main branch, your git `user.name` value, `git status` output, and recent commits. The `includeGitInstructions` setting, `true` by default, controls both pieces. Cloud sessions never get the snapshot.